`Config` is a dataclass in `constants.py` that holds all tunable settings of the computer-use-best-practices quickstart, the macOS reference agent in Anthropic's claude-quickstarts repository. The instance in use at run time is `constants.cfg`. Other parts of the codebase get their values by reading `cfg.<field>`, an arrangement that gives the project one source of truth for its configuration.